**Surely deleting the `wag` credential and revoking the token locks an agent out on the spot?**

Neither does. With workload authorization grants (beta) in self-hosted Claude Managed Agents, deleting or archiving the `wag` credential or its vault makes running sessions call the MCP server with another credential or with none. Leave both in place.

Revocation lags as well. An issued token can work until it expires, even after it's revoked. Your servers also reuse a session's token until it nears expiry, for an hour at most, and until then the session can miss changes made at the authorization server. To stop the agent, begin by removing the MCP server's entries and toolsets from the agent and its subagents.